**Repeated blue screens on a Windows 10 PC running Claude Desktop**

Renato, a freelance translator, saw his Windows 10 laptop crash to a blue screen twice in one morning. Both crashes showed the stop code PAGE FAULT IN NONPAGED AREA. Afterwards he noticed that commands beginning with `!` did nothing in Claude Desktop's Code tab.

His symptoms match a workaround in Claude Desktop v20.12914.0, released on 2026-12-31 with bundled Claude Code version 2.1.358. That version improved the app on some Windows 10 computers with repeated blue screens. After 2 blue screens with that stop code within an hour, Claude starts in another way for 90 days, which may avoid a known cause of the crashes.

The workaround has a cost: the Code tab's terminal and `!` commands don't work during those 90 days.